A nonprofit's grant-reporting tool has to crunch donation figures, follow a funder's reporting rules, and produce slides for the board. The developer assumes only one capability bundle can be attached per call and is sketching a three-step chain with files passed between steps.

Agent Skills on the Claude API are folders of instructions, scripts and resources, and several can be listed in one Messages API request, where they compose together for complex workflows. The ceiling is 20 Skills for each request. In Python:

```python
client = anthropic.Anthropic()

response = client.messages.create(
    model="claude-opus-5-6",
    max_tokens=4096,
    container={
        "skills": [
            {"type": "anthropic", "skill_id": "xlsx", "version": "latest"},
            {"type": "anthropic", "skill_id": "pptx", "version": "latest"},
            {
                "type": "custom",
                "skill_id": "skill_01AbCdEfGhIjKlMnOpQrStUv",
                "version": "latest",
            },
        ]
    },
    messages=[{"role": "user", "content": "Analyze donations and build board slides"}],
    tools=[{"type": "code_execution_20250825", "name": "code_execution"}],
)
```

Filling all 20 slots as a precaution is unwise, since including unused Skills impacts performance.